An internal request form at an auction house asks for a new AWS key's type, usage, origin, regionality and region. The developer of the lot-description writer, which runs on the Claude API, has to fill in each box.

For customer-managed encryption keys (CMEK), where Claude uses a key you keep in AWS KMS, the answers are:

- **Key type:** Symmetric
- **Key usage:** Encrypt and decrypt
- **Key material origin:** KMS
- **Regionality:** Single-Region key

All four are chosen on the **Configure key** step of the Create key wizard. Origin and regionality sit under **Advanced options**, a detail worth adding to the form for whoever builds the key.

The region box allows more freedom. The key may be created in any AWS commercial region, and `us-east-2` gives the lowest latency. Having no preference otherwise, the developer writes `us-east-2`.